The `stop` method of `client.beta.environments.work` halts a single work item in a Claude Managed Agents (beta) self-hosted environment. It takes the work ID as a positional argument and the environment ID as a keyword argument, and what comes back is `work.state`. In Python:

```python
client = anthropic.Anthropic()
client.beta.environments.work.stop(work_id, environment_id=environment_id)
```

The REST equivalent is `POST /v1/environments/{id}/work/{work_id}/stop`. Authentication uses `x-api-key`, so run this code away from the worker host. An API key set on that host is exposed to the agent's tool calls.